**How does the metrics-review skill score OKRs, and when?**

There are two checkpoints in the metrics-review skill of Anthropic's product-management plugin. At mid-period, the team reviews its OKRs (Objectives and Key Results) and shifts how effort is allocated if some Key Results are clearly off track. At the end of the period, the team grades the OKRs, and the skill asks that the grading be honest. The scale has three bands:

- 0.0-0.3 counts as missed.
- 0.4-0.6 counts as progress.
- 0.7-1.0 counts as achieved.

The achieved band starts at 0.7, which matches the skill's separate advice that 70% completion is the target for stretch OKRs.